When one turn contains several calls to members of `computer_toolset_20260801` or `browser_toolset_20260801`, your application must run them in the sequence given. The Claude Messages API term for such a group is a batch action. In the results that you send back, repeat `toolset_name` solely for member calls, and leave it off the result of a custom tool or any other non-member tool.